Sealed Safety Data is the encrypted form in which Enterprise Frontier Safeguards (EFS) stores a platform's prompts and instructions. When a customer holds their own EFS bucket, the prompts and instructions that the platform includes in that customer's traffic are stored in the customer's bucket as Sealed Safety Data. The customer's team can't read it, even though the customer holds the bucket.